An invoice-summarizing service for small accounting firms has a billing screen, and its developer wants each firm to approve, from inside the app, a billing link to the firm's Claude organization. Claude Platform OAuth covers this with the Linked billing button. The button has one phrase, "Link your Claude organization", and its `href` points to the route on the service's own back end that starts the approval. Anthropic's sample names that route `/claude/billing/link`.

```html
<a class="claude-button" href="/claude/billing/link">
  <!-- inline Claude logo <svg> from Anthropic's sample -->
  Link your Claude organization
</a>
```

The markup also needs the Claude button CSS. Claude Platform OAuth is a Beta Service, so endpoints, parameters and behavior can change during the beta, and it might not be suitable for production use.